**Our workers spin up fresh for each request. Does that break Claude's file and shell tools?**

*We run the Claude API behind short-lived workers. Claude created `notes.md` with the text editor tool, and on the following turn the file was gone. I assumed the API kept a workspace for each conversation.*

There is no such workspace. The Claude API is stateless, and both the bash tool and the text editor tool are executed by your code. Your application is what maintains the filesystem between turns for the text editor tool, and the shell session between turns for the bash tool. A worker that discards its disk and its shell after one request loses both. Arrange for each turn's `tool_use` requests to reach the same files and the same shell session that the earlier turns used.